**proxychains and iptables redirection**

proxychains and iptables redirection are two ways to cover tools that ignore `HTTP_PROXY`/`HTTPS_PROXY` in a Claude Code or Agent SDK deployment. proxychains intercepts network calls. iptables can be configured to redirect outbound traffic to a transparent proxy, meaning one that intercepts at the network level and needs no client configuration. Each of them only ensures that traffic actually reaches the proxy. To inspect or modify HTTPS requests, both still require the TLS-terminating proxy (which decrypts and re-encrypts traffic) and its trusted CA certificate.